Where do you find the identifier of your Anthropic organization? You need it ahead of time if GitHub Actions workflows are going to authenticate to the Claude API through Workload Identity Federation, since the organization ID is among the prerequisites for that setup. Open the Claude Console and visit `platform.claude.com/settings/organization`. The ID appears on that page, which is named Organization.